**Q: One of our three services sets `inference_geo` to US and the other two leave it out. Does the setting carry over within the workspace? This is Claude Models on Google Cloud (Anthropic managed).**

It doesn't carry over. `inference_geo`, the data residency parameter, is set per request, and a request that omits it gets the default, `"global"`. Your other two services are therefore not getting US-only inference. Every request that should stay in the US needs the field:

```json
"inference_geo": "us"
```

Those requests cost 1.1x the price, so adding the field to the other two services raises their cost by that factor. A workspace-level fix isn't available, because the workspace's geo settings are read-only on Claude Models on Google Cloud (Anthropic managed).